**Got `bundle_on_call` from the Claude Tag API. Going by the name, I figure it means the Bundle is busy right now. Is that what it's telling me?**

No, the code describes where the Bundle is managed. In the beta Claude Tag organization API, `bundle_on_call` is an HTTP 400 error meaning that the Bundle is managed in claude.ai and can't be changed through the API. Its details object, `BetaBundleOnCallErrorDetails`, contains just `error_code: "bundle_on_call"`. A different 400 error, `bundle_attachment_not_supported`, also points to claude.ai, but for its own reason: the Bundle has an attachment that the API does not support editing.